The field-service meeting embed is the first of the Android Meeting SDK scenarios in the partner-built Zoom plugin for Claude. In it, a technician app embeds the Zoom meeting using the default UI. The app joins with attendee join tokens that its backend supplies, and it adds two things on top of the meeting: device telemetry and service-quality diagnostics.